**Twenty Claude models across five families accept your tools**

Seven are Opus: claude-opus-4-5-20251101, claude-opus-4-6, claude-opus-4-7, claude-opus-4-8, claude-opus-5, claude-opus-5-5 and claude-opus-5-6. Sonnet contributes claude-sonnet-4-6, claude-sonnet-5, claude-sonnet-5-5 and claude-sonnet-5-6. Mythos also has four: claude-mythos-preview, claude-mythos-5, claude-mythos-5-1 and claude-mythos-5-2. The Fable models are claude-fable-5, claude-fable-5-1 and claude-fable-5-2, and the Haiku pair is claude-haiku-4-5-20251001 and claude-haiku-5-5. Every one of them is a supported model for defining tools, the stable Claude Platform feature for specifying tool schemas and descriptions.